Four different things can be cut in a tool-using agent on Claude Platform, and a separate feature handles each one. Stale `tool_result` blocks (tool outputs) lingering in the history are the job of context editing. The token cost of sending the same tool definitions repeatedly is lowered by prompt caching. The number of `tool_result` roundtrips drops with programmatic tool calling. Tool definitions that would otherwise load into context upfront are held back by tool search.